The organizer of a conference changes venue, and the developer of an event-planning assistant on Claude Managed Agents wants to adjust the existing session in four ways: rename it, retag it, give it a different MCP server, and attach new credentials for that server.

A session update handles the first three. It can override `title`, `metadata`, and the session-local `agent.tools` and `agent.mcp_servers`.

The fourth does not work. `vault_ids`, the session's references to MCP credentials, is create-only, and an update request that sets it is rejected. The developer has to supply the vault IDs when a session is created, so different ones call for a new session.

One more field has its own rule: `budget`, the spend cap set at session creation, can only be changed or removed through an update. Its amount is in cents, so "500" means $5.